**Multi-model topologies in a Claude cost-reduction search**

An eval-driven cost-reduction search tries to make a Claude-powered app cheaper at equal or better quality, using an eval to measure both. It works through its levers in a fixed order, and the last one, Step 6, is the multi-model topology: an arrangement in which several models share the work as a team. This lever is opened only after a preflight on the shape of the task, and the usual outcome is that it is never used.

Its place at the end comes from measurement. In every comparison measured, a single strong model running at the right effort level beat every team shape on the cost-score plane, the view that weighs what a configuration costs against the score it earns.

The economics behind that result turn on two words. *Substitution* means that the cheap model does the work instead of the strong one. *Addition* means that a cheap helper works alongside a strong lead. Cheap tokens pay by substitution and never by addition, because a strong lead spends roughly an order of magnitude in its own tokens to consume the cheap help.

A team candidate also faces a demanding reference point. By Step 6, the search has already walked combinations of model and effort in Step 2 and holds a model×effort frontier for single models. That frontier is the bar. The question to put to any topology is whether it beats what the effort dial gives for free. These findings reflect measured behavior on representative benchmark evals, so re-measure them on the app's own eval.